Payroll accruals in the `journal-entry-prep` skill of Anthropic's finance plugin accrue compensation and related costs for the period. The skill gives four typical entries:

- Salary accrual, for pay periods not aligned with month-end: debit salary expense (by department), credit accrued payroll.
- Bonus accrual: debit bonus expense (by department), credit accrued bonus.
- Benefits accrual: debit benefits expense, credit accrued benefits.
- Payroll tax accrual: debit payroll tax expense, credit accrued payroll taxes.